Content that will never be transmitted again can still determine whether later turns pass their check. When the Claude API summarizes part of a conversation, the version of those messages submitted for summarizing stays the reference for the turns kept afterward. A client that continues taking turns while the summary is being written should therefore leave those messages exactly as sent. This holds for on-demand compaction (beta `compact-2026-09-04`), even though nothing ahead of the `compaction` block is sent later.